**Why an External Storage ID can look like an ARN**

A value shaped like `arn:<partition>:s3:::<bucket_name>` can appear where an ID starting with `estrg_` would be expected in the beta Delete External Storage endpoint. The string is a bucket ARN, and its `<partition>` segment is filled with the partition that the bucket's region belongs to. Such a value is the External Storage ID under two conditions: access is through Claude Platform on AWS, and the storage has `provider_config.type` set to `aws`.